Connector user counts that rise, or turn from `null` into a number, for November 19, 2026 (UTC) or later can reflect a correction in the Claude Enterprise Analytics API. Days before that date were not recounted. Connector users had been missed in chats that the session counting change reached, and most organizations now see most of them. The corrected fields are `managed_auth_distinct_user_count` and `individual_auth_distinct_user_count`, both returned by Get Connector Usage.